**I've added an advisor to my Claude Managed Agents agent. How do I tell it when to ask for help and when to just get on with it?**

Write the policy into the agent's system prompt. In Managed Agents (beta, `managed-agents-2026-04-01`), the advisor is a more capable model that the working model reaches through an `advisor` tool with no input, so the prompt governs when the tool gets called. A prompt for an API-design agent can name the decisions worth escalating, keep routine work local and require follow-through:

```python
SYSTEM = """You are a backend engineer designing HTTP APIs.
You have an advisor: a more capable model that can review your conversation so far and
send back guidance. Consult it with the advisor tool before you commit to any decision
that would be expensive to reverse once clients depend on it: identifier and idempotency
schemes, pagination contracts, error semantics, versioning. Do routine drafting yourself.
When you consult, act on the guidance you get back and say what you changed."""
```

Pass it as `system=SYSTEM` to `client.beta.agents.create` in the Python SDK.